**`autoConnectIde`**

`autoConnectIde` is a Boolean global config key for Claude Code, stored in `~/.claude.json`, with a default of `false`. Setting it to `true` makes Claude Code connect automatically to a running IDE when you start it from an external terminal. Leaving it `false` stops only that external-terminal connection: Claude Code still connects inside a VS Code or JetBrains terminal, or when run with `--ide`.

```json
{
  "autoConnectIde": true
}
```